Cache writes and cache reads on Claude Sonnet 5.5 each have their own rate, which can be set beside the $2 base input price per million tokens (MTok):

| Prompt caching operation | Price |
| :---- | :---- |
| 5-minute cache write | $2.50 / MTok |
| 1-hour cache write | $4 / MTok |
| Cache read | $0.10 / MTok |

Prompt caching applies on this model only when the prompt is 512 tokens or longer.